# Worked example: what callAgent sends to the Claude API

In the email-agent demo of Anthropic's claude-agent-sdk-demos repository, a listener (a TypeScript script triggered by an email event) can ask Claude for structured data through `context.callAgent`. Suppose a handler makes this call:

```typescript
const details = await context.callAgent<{ isMeetingRequest: boolean }>({
  prompt: `Is this a meeting request? ${email.subject}`,
  schema: {
    type: "object",
    properties: { isMeetingRequest: { type: "boolean" } },
    required: ["isMeetingRequest"]
  },
  model: "sonnet"
});
```

**Step 1: the client.** `callAgent` builds a client from `@anthropic-ai/sdk`, passing `apiKey: process.env.ANTHROPIC_API_KEY`.

**Step 2: the model.** The demo was written for older Claude models dated 2024 and 2025, and it translates short names into fixed IDs. Here `sonnet` becomes `claude-sonnet-4-20250514`. The name `opus` would become `claude-opus-4-20250514`, and `haiku`, the choice when `model` is omitted, would become `claude-3-5-haiku-20241022`.

**Step 3: the request.** The prompt goes out as a single user message, and the schema becomes the input schema of a tool that the request forces:

```typescript
const response = await anthropic.messages.create({
  model,
  max_tokens: 4096,
  messages: [{ role: "user", content: options.prompt }],
  tools: [{
    name: "respond",
    description: "Respond with structured data matching the schema",
    input_schema: options.schema
  }],
  tool_choice: { type: "tool", name: "respond" }
});
```

**Step 4: the result.** The code looks for the tool call with `response.content.find((block) => block.type === "tool_use")`. If it finds one, that block's `input` is returned as the typed result and ends up in `details`. If the response holds no `tool_use` block, `callAgent` throws "Agent did not return structured response".